**Questions and answers on structured outputs for Claude**

**What errors is structured outputs meant to remove?**
Structured outputs, a Claude Developer Platform feature announced on November 14, 2025 for Claude Sonnet 4.5 and Claude Opus 4.1, makes responses conform to a schema that the developer defines. Anthropic says developers can thereby eliminate failed tool calls and parsing errors related to schemas.

**In what kinds of work does that apply?**
Anthropic gives three examples: extracting data from images, orchestrating agents and integrating with external APIs.

**What changes in the application's code?**
By Anthropic's account, the codebase becomes simpler because failover logic and complex error handling are no longer needed. The company also cites fewer retries and reliable output as the end result.

**Does it work with Claude Haiku 4.5?**
Yes. Anthropic's update of December 4, 2025 said the feature had become available on Claude Haiku 4.5, with support on the Claude Developer Platform natively and in Microsoft Foundry.

**Has a customer commented on it?**
Anthropic's November 2025 announcement quoted OpenRouter, which it described as offering more than 4 million developers a single, unified interface to all major AI models. OpenRouter's COO, Chris Clark, called structured outputs "a really valuable part of the agentic AI stack". His reasoning was that agents constantly ingest and produce structured data, so the feature closes a real gap for developers. Clark added that agent workflows run reliably every time, which lets teams focus on their customers instead of debugging tool calls.